An unreachable service, an absent fixture or a missing dependency can sink a case in an eval of a Claude application no matter which variant runs it. If a missing package is why all variants fail, the score reflects the setup around the task. First confirm that the difficulty was not placed there on purpose, because deliberate obstacles are distinct from accidental gaps. Accidental gaps mean the eval fails the requirement for a complete and functional environment.